# Choosing an FDA pathway for a drug or biologic in the clinical-trial-protocol skill

The clinical-trial-protocol skill in Anthropic's anthropics/healthcare GitHub repository is a Claude Code skill that drafts preliminary trial protocols. Step 2.2 of its research step covers drug and biologics regulation, and it runs only when the intervention type is "drug" or "biologics".

**First, classify the product.** Claude is told to query Drugs@FDA and the Orange Book for the drug's name and settle these questions:

- Is it a new chemical entity (NCE) or a previously approved moiety?
- Is it over-the-counter or prescription (21 CFR 330-358)?
- Is it a controlled substance in Schedule I-V (21 CFR 1308)?
- Is it a small molecule, a biologic or a biosimilar?

**Next, pick one of four research tracks.**

| If the product is | Follow |
|---|---|
| A generic of an approved drug | ANDA (abbreviated new drug application) track |
| An approved product with a new dose, route, indication or formulation | 505(b)(2) track |
| A new chemical entity | NDA (new drug application) track |
| A biologic | BLA (biologics license application) track |

**Then handle the IND, whichever track applied.** The skill states that every investigational drug or biologic needs an investigational new drug application (IND). Devices have a non-significant-risk (NSR) route under their IDE rules, and drugs have nothing equivalent. Submission comes before Phase 1 trials begin, and the FDA has a 30-day review period before the study starts.

**Finally, record the IND plan.** Claude documents whether Type A, B or C meetings are needed, how clinical hold risk will be mitigated, the relevant CFR citations (21 CFR 312 for the IND), and compliance with ICH E6 (GCP), E9 (statistics) and E10 (control group).

The skill's output is not an official FDA or IRB determination.